Counts, streaks, and lists entered in a widget that Claude made for iPhone or iPad can disappear when the widget is cut off from an app. Three cases cause the loss. The person takes back the widget's access to an app. The person disconnects or turns off an app the widget uses. Or the person does that to an app the widget's scheduled task uses, provided Claude listed the app in the widget. These connected-app rules cover the widgets beta on the Pro, Max, and Ultra plans.